`retrieve_metadata`, a method on `client.files` in the Anthropic Python SDK, looks up a single Claude Files API file by its file ID. The object it returns describes that file, with `filename` for the name and `mime_type` for the MIME type. Because the Files API is out of beta, the call goes through `client.files` without a beta header, which takes SDK 0.124.0 or later.

```python
import anthropic

client = anthropic.Anthropic()

file_info = client.files.retrieve_metadata("file_011CNha8iCJcU1wXNR6q4V8w")
print(f"Filename: {file_info.filename}")
print(f"MIME type: {file_info.mime_type}")
```